To see only members' personal plugin marketplaces in a Claude Enterprise organization, filter on the value `user`; for the organization's own, filter on `organization`. Both are values of `owner_type`. Narrowing by where Plugins come from uses a second parameter, `source`: uploaded Plugins correspond to `manual`, and Git-synchronized ones to `github`, `gitlab` or `public_git`. Filtering cannot surface Anthropic's catalog, because `directory` marketplaces never appear in the results. The two query parameters belong to the Plugins API's `GET /v1/organizations/plugin_marketplaces`.